**Typical week in the study-plan skill's cram mode? And the final days?**

In cram mode, which the study-plan skill in Anthropic's claude-for-legal Law Student plugin uses when the exam is less than four weeks away, the schedule has MBE blocks every day, because volume matters at that stage. Essay practice comes every other day, and there is one simulated exam per week. The end of the plan eases off: the skill calls for sleep and a taper over the last 2-3 days, and it says not to schedule hard drilling the day before the exam. According to the skill, students who cram through the night before score worse.